**A separate throttle for every report**

A pharmacy chain's collector pulls user activity, skill usage, connector usage and cost in four parallel workers. The developer capped each worker at 60 calls a minute, and the collector still gets rate limited. His next idea is a dedicated key per worker.

Neither design matches how the Claude Enterprise Analytics API limits traffic. The limit belongs to the organization, not to each key, and the default is 60 requests per minute across all of the API's endpoints combined. Four workers at 60 each can ask for 240 a minute, and extra keys draw on the same allowance.

The fix is a single shared throttle in front of all workers, or fixed shares such as 15 requests per minute each. If the collector cannot finish its work within the default, the chain contacts its Anthropic account team to discuss adjusting the limit.